The thinking `display` field on the Claude API is an example of a display setting that can carry a cost. It decides what streams while the model thinks, which can put something in front of the user sooner, but a display setting can also make the answer itself arrive later. For that reason, an improvement in the time until the user first sees anything is checked against two other measurements, time to first text and time to finish, before the change counts as a win.